**Which instructions load ahead of user and project CLAUDE.md in Claude Code**

Before Claude Code loads a developer's user CLAUDE.md or a repository's project CLAUDE.md, it loads the organization's managed instructions. These can arrive as a managed CLAUDE.md file or as text embedded in `managed-settings.json`, and the two forms have the same precedence. The embedded form is the `claudeMd` key. Whatever an administrator writes there reaches every user of the machine, whichever repository is open, provided the key sits in managed or policy settings rather than in user, project, or local settings.